Before writing any integration code, a systems administrator at a publishing house wants a quick terminal check of which colleagues have asked for a connector in their Claude Enterprise organization.

One curl command against List Connector Request Requesters, part of the beta Connectors API, does it:

```bash
curl https://api.anthropic.com/v1/organizations/connector_requests/$DIRECTORY_CONNECTOR_ID/requesters \
    -H 'anthropic-version: 2026-10-21' \
    -H 'anthropic-beta: ce-connectors-2026-09-16' \
    -H "Authorization: Bearer $ANTHROPIC_API_KEY"
```

He sets `DIRECTORY_CONNECTOR_ID` to the connector's directory listing ID, which starts with `mcpd_`. `ANTHROPIC_API_KEY` holds an Admin API key with the `read:connectors` or `read:org_audit` scope, or a Compliance Access Key with `read:compliance_org_data`, a scope accepted only while the Compliance API is enabled. The key travels as a bearer token in the `Authorization` header. Dropping the `anthropic-beta` line turns the answer into a `404`. Claude Platform (Claude Console) organizations and those with HIPAA readiness enabled cannot use the Connectors API.